**I assumed COBOL was basically dead and only survived in a few museum-piece systems. Is anyone still running it?**

That assumption is wrong, according to Anthropic's article "COBOL Modernization with AI: Breaking the Cost Barrier." The article says COBOL handles an estimated 95% of ATM transactions in the US. It also says that hundreds of billions of lines of COBOL run in production every day, and it names finance, airlines and government as sectors whose critical systems are powered by the language. The 95% number is given as an estimate, and it applies to the United States.